Three questions come up when Claude Haiku 5.5 loses reasoning to the Claude API's preserved-thinking check, which matches each `thinking` block to the history before it. What differs between one request body and the next, in the compared parts and in the API's terms? `prefix_diff.py` answers that. Which code in the repository looks like a typical culprit? The same script's `--scan` option greps for it. What did the API actually drop, and why, in each turn and each conversation? Replaying the capture with the controls on through `drop_block_probe.py` records that.